Can an existing coordinator agent, say an engineering lead that already delegates to reviewers, be placed on the roster of a higher-level coordinator? Claude Managed Agents multiagent sessions (beta) do not allow it. Delegation goes a single level deep, from the coordinator to the agents on its roster, so a design shaped as manager, team lead and worker does not fit. Any agent listed as a roster member must come without its own `multiagent` configuration.